Writing to the prompt cache cost $3.75/MTok (per million tokens) and reading from it cost $0.30/MTok, against $3/MTok for ordinary input and $15/MTok for output, for one of the models listed when Anthropic announced prompt caching. That model had a 200K context window, and Anthropic then called it its most intelligent model to date. It was Claude 3.5 Sonnet.